**Decision guide: choosing a skill in Google Ads and Meta Ads Skills by PaidSync.ai**

The Claude marketplace plugin Google Ads and Meta Ads Skills by PaidSync.ai includes several skills, and the question being asked usually points to one of them. The descriptions below follow the plugin's listing.

**If the question is "where am I wasting money", use `ad-waste-finder`.** It locates wasted ad money and ranks the waste in dollars. Its inputs are search terms exports from Google Ads or Microsoft Advertising and ads exports from Meta or LinkedIn.

**If the question is "why did results drop" or the complaint is "CPA went up", use `ads-drop-diagnosis`.** CPA is a measure of cost per result. This skill explains why results fell or why cost per result rose, reading day-by-day or two-period exports from Google Ads, Microsoft, Meta or LinkedIn.

**If the request is "how did we do" or "weekly report", use `ads-results-recap`.** It writes a recap for a week, a month or any other period, addressed to the owner, a boss or a client, and it draws on Google Ads, Microsoft, Meta, LinkedIn and GA4 (Google Analytics 4) exports.

**If the ad text needs review or new text is needed, use `ad-copy-writer`.** It keeps the copy within each platform's limits and builds it from what already wins in the account and what people actually search. Its formats include Google and Microsoft responsive search ads and Meta ads.

The plugin also includes `ad-budget-pacing` and `agency-weekly-check`, together with the Paidsync connector.